A successful response can hide a gap in an export. Say a Compliance API listing of local sessions (run on users' machines) stops on the retention overrides 503, and the job resumes two days later from where it paused. The request is not rejected, yet sessions can be skipped, because a token older than 24 hours is re-evaluated against the retention boundary in force at that moment. The safe choice is to discard the saved list page token and start over without `page`.